Anthropic says it has developed a proven approach to bringing AI to life sciences organizations, worked out alongside its customers and built for the realities of regulated science. The approach has three steps, in order: lay the foundation, launch a pilot, and scale impact. It is set out in Anthropic's Enterprise AI Transformation Guide for Life Sciences, which covers what matters at each step.